Creating an enrollment link, the URL that sends an end customer to Anthropic's Verification Portal to link their Claude Platform user profile, is an optional step. A platform can leave it out when none of its end customers needs an Anthropic program through that platform. It can also leave it out when link creation isn't enabled for its organization. Zero data retention (ZDR) is handled separately: where Anthropic has told a platform that its end customers apply for ZDR from this link, ZDR comes with its own conditions and its own status field.